# How to install Claude Code in Windows PowerShell through a proxy

1. **Set the proxy in Windows if you use PowerShell 5.1.** Windows PowerShell 5.1 is the version included with Windows, and in it the install script downloads through the proxy set on the **Settings > Network & internet > Proxy** page. Confirm that your proxy appears there.

2. **Open a new PowerShell window, set both variables and install.** Replace the example address with your own proxy:

   ```powershell
   $env:HTTP_PROXY = 'http://proxy.example.com:8080'
   $env:HTTPS_PROXY = 'http://proxy.example.com:8080'
   irm https://claude.ai/install.ps1 | iex
   ```

3. **Test the download host if the install fails.** Claude Code's installer downloads from `downloads.claude.ai`:

   ```powershell
   curl.exe -sI https://downloads.claude.ai/claude-code-releases/latest
   ```

   Keep the `.exe` suffix. PowerShell maps plain `curl` to `Invoke-WebRequest`, which does not accept the `-sI` flags. On macOS and Linux, the same test uses plain `curl`.

4. **Read what the installer prints.** PATH is the list of directories that your shell searches for programs. The line `Added to PATH` tells you that the installer updated it, and the `Next:` line names your remaining step, such as opening a new terminal. If you see `Setup notes:`, follow the fix printed with `Native installation exists but C:\Users\you\.local\bin is not in your PATH.`

5. **Run `claude`.** On Windows the program lands at `%USERPROFILE%\.local\bin\claude.exe`, and its counterpart on macOS and Linux is `~/.local/bin/claude`. A `not recognized` error after a successful install means that this directory is missing from your PATH.